A tech lead at a video-captioning startup is planning next quarter's work. His team's remote MCP server already works as a connector in Claude, and he wants users to hand it files and get files back. He needs to know what the feature is built on and how settled it is before he estimates the effort.

The feature is file transfers for Claude connectors, and it's meant for developers in his position: those whose remote MCP server is already a working connector in Claude. A team without a server would build one first.

File transfers run on an MCP extension called File Uploads and Downloads, identified as `io.modelcontextprotocol/files`. The extension is experimental, and developers should expect breaking changes to it, so his estimate should leave room to revise the upload and download code after launch.